**Running your own logic around custom tool calls**

Every time an agent on Claude Managed Agents (beta) calls a custom tool, the session emits an `agent.custom_tool_use` event, and your client answers it with `user.custom_tool_result`. Because the client stands between the request and the reply, it can inspect the call before running the tool and handle the result before returning it. Code that lived in the Claude Agent SDK's `PreToolUse` and `PostToolUse` hooks belongs at that spot when the tools involved are custom tools.